**Q: If Claude is the one operating the browser, how does the password reach the form? I assumed 1Password hands it to Claude and Claude types it in.**

That isn't the route it takes. In 1Password for Claude, the credential is injected through a secure channel that 1Password itself handles, outside of Claude's view. Claude requests the login, you approve the request, and 1Password does the filling.

Your credentials remain encrypted in 1Password and under your control, so Claude is never handed a password to type. 1Password for Claude is a beta for paid Claude plans (Pro, Max, Ultra, Team, Enterprise), used through Claude Desktop on macOS together with Claude in Chrome.